**Q: Zoom wants to validate my webhook URL. The Zoom plugin's dashboard example answers that challenge before it even checks the signature, correct?**

Correct. In the meeting dashboard example from the Zoom plugin (partner-built/zoom-plugin in anthropics/knowledge-work-plugins), the `endpoint.url_validation` event is the first thing `POST /webhooks/zoom` looks for, ahead of signature verification. The handler computes the HMAC-SHA256 hex digest of `payload.plainToken` with `ZOOM_WEBHOOK_SECRET` and replies with JSON holding the original `plainToken` and the hash as `encryptedToken`.

```javascript
if (req.body.event === 'endpoint.url_validation') {
  const hash = crypto
    .createHmac('sha256', process.env.ZOOM_WEBHOOK_SECRET)
    .update(req.body.payload.plainToken)
    .digest('hex');
  return res.json({
    plainToken: req.body.payload.plainToken,
    encryptedToken: hash
  });
}
```